For an hour, a developer at a trade-show lead-capture company has hunted for a button that connects the company's Microsoft Foundry setup to Anthropic. An exhibitor client wants to apply to Anthropic directly, and the product's Claude calls run on Foundry.

For end-customer zero data retention (ZDR) on Microsoft Foundry, the route is a request: the platform asks its account team to link its Foundry organization.

A second question belongs in the same message, namely how to send the traffic of end customers Anthropic approves. On cloud platforms ZDR can cover a whole account, project, or subscription, so the account team advises on routing. The company should make contact before accepting the Platform Zero Data Retention terms, because access might have to be set up first. It continues to create user profiles and enrollment links from an organization on the Claude API.